**`_due_system_messages()`: exit check, then enter or refresh**

`_due_system_messages()` returns the system messages owed on a turn in `ModeAgent`, the agent class of Anthropic's Python orchestration mode example for the Claude API (`claude-opus-5-6`). A pending exit is handled first. Entry text and refresher are alternatives, considered only while the fan-out mode is on. Otherwise the list stays empty.

```python
due = []
if self._exit_pending:
    self._exit_pending = False
    self._mode_announced = False
    due.append({"role": "system", "content": MODE_EXIT})
if self.mode_on:
    if not self._mode_announced:
        self._mode_announced = True
        self._turns_since_reminder = 0
        due.append({"role": "system", "content": MODE_ENTER})
    elif self._turns_since_reminder >= TURNS_BETWEEN_REFRESHERS:
        self._turns_since_reminder = 0
        due.append({"role": "system", "content": MODE_REFRESH})
return due
```

Mid-conversation system messages require a supporting model and platform.